**Beginner question: when people say an eval "runs the app," what gets run? My whole Claude project, frontend and all?**

For an eval, "the app" means the entry point of the one flow you are measuring: the function, endpoint or script that takes a user input and produces the output that matters. In a project that drafts meeting summaries, that could be the single endpoint that receives a transcript and returns the summary.

Once you have located it, read enough of its code to learn five things: the model, the provider it calls (first-party Anthropic API, Claude Platform on AWS, Amazon Bedrock, Vertex AI or Foundry), the system prompt, the tools, and what the output looks like. Anyone working on the eval with you should agree on this entry point.